A deployment lead has a problem with timing. Staff lost access to Claude in the browser when Claude for Government Web was retired, but some of the agency's devices aren't ready for Cowork. He is considering delaying the whole rollout until every machine is prepared.

The delay isn't required. An agency deploying Claude Desktop for Claude for Government can roll out Chat first and enable Cowork later. Chat, Cowork, and Code are all parts of the Claude Desktop app, which the IT team deploys along with the managed settings that connect it to Claude for Government. He can get people working in Chat now and turn on Cowork at a later stage.